A restaurant manager reads his nightly numbers on a device set to dark display, and a developer friend asks how the pages handle that. The answer is in the artifact CSS of Anthropic's small-business plugin, which supplies a dark palette in two places with the same values. Shortened to three of the color properties, the rules are:

```css
@media (prefers-color-scheme: dark) {
  :root:not([data-theme="light"]) {
    --ink: #EDEAE2;
    --paper: #14201C;
    --accent: #4FBFA5;
  }
}

:root[data-theme="dark"] {
  --ink: #EDEAE2;
  --paper: #14201C;
  --accent: #4FBFA5;
}
```

The first block applies when the device prefers a dark color scheme, unless the page's root element has `data-theme` set to `light`. The second rule sits outside the media query and applies when the root element has `data-theme` set to `dark`. The manager's device setting triggers the first block.